Three curly braces on each side mark a placeholder in a Resend email template, in this form:

```
{{{VARIABLE}}}
```

An AI agent can work with such placeholders while composing a template's content. It can also publish a template, duplicate one, or create, list, get, update and remove templates. The integration that provides these template features is the Resend connector, found in the Claude marketplace.